Where are the deployment decisions for Claude Sonnet 5.5 written down? They appear in the same Anthropic document that holds the model's safety evaluations, so a reader interested in either subject goes to one place. That document is the Claude Sonnet 5.5 system card, available on anthropic.com at https://www.anthropic.com/document/claude-sonnet-5-5-system-card.